A spreadsheet at a grant-writing service shows one proposal costing 1,250 dollars, and the owner is alarmed. The figure was copied from a Claude Managed Agents session, where `usage.list_cost` had an amount of `"1250"`. That amount is an integer string in minor units, that is, cents, so it means $12.50.

`list_cost` has the shape `{amount, currency}` and prices the session's consumption at public list rates. The import script should parse the string and divide by 100.

The rest of the `usage` object helps explain a cost. It contains token counts, `server_tool_use` with the number of web search and web fetch requests, and `active_seconds`, the time during which at least one thread was running. All of `usage` is cumulative for the session, so the script should record the latest reading; adding up successive readings would count the same consumption more than once.